# Code review: an unconstrained dependency in a Claude Code plugin

**Change under review:** the Claude Code plugin `deploy-kit` now calls MCP tools from another plugin, `secrets-vault`. The author added it to `.claude-plugin/plugin.json`:

```json
{
  "name": "deploy-kit",
  "version": "3.1.0",
  "dependencies": ["secrets-vault"]
}
```

**Comment 1: valid, but open to every release.** A string entry is allowed. It can be the plugin name alone, as here, or `"name@marketplace"` when the plugin should resolve in another marketplace. A bare string accepts any version, though. Should a future `secrets-vault` release rename one of the MCP tools we call, `deploy-kit` breaks for each user who updates.

**Comment 2: use the object form.** A version constraint needs an object whose fields are all strings:

```json
"dependencies": [
  { "name": "secrets-vault", "version": "~2.1.0" }
]
```

`name` is required and must be the plugin name as it appears in its marketplace entry. The `marketplace` field can stay out, because Claude Code then looks up `secrets-vault` in the same marketplace as `deploy-kit`. Setting `marketplace` points the lookup at a different marketplace, and an allowlist controls that case.

**Comment 3: pick the range you tested.** `version` takes a node-semver range. `~2.1.0`, `^2.0`, `>=1.4` and `=2.1.0` are all valid forms.

**Comment 4: check upstream before merging.** `secrets-vault` is git-backed, so confirm that its maintainer tags releases. The constraint resolves against those tags.